Halfway through a set, Sam, a graduate student, squints at his phone and scrolls through long paragraphs to find the next exercise. The routine in Apple Notes reads like a report, not a workout card.

Apple Notes needs a different structure than a normal file output. When Claude creates a note through the "Read and Write Apple Notes" desktop extension in the Claude desktop app on a Mac, Sam should ask for three things: HTML `<br>` tags for spacing between lines and sections, abbreviations to keep things brief, and priority on quick-reference information. Together they make the note easy to view on mobile. He adds this to his request:

```
Format for Apple Notes on my phone. Use HTML <br> tags in order to create natural line breaks. Use abbreviations and keep it scannable - clear headers, quick reference info only, cut verbose explanations. Optimize for mobile, not desktop.
```